**Q: Some plugins in our marketplace point to sources outside it: one private GitHub repo and one on a different Git host. The validation says the GitHub one isn't found, but it definitely exists. What's going on?**

The repository is being fetched without credentials. When the Claude Plugins API's Validate Plugin Marketplace Archive endpoint (Claude Enterprise only) checks your `.zip`, it retrieves plugin sources that live outside the marketplace anonymously from GitHub. A private repository therefore appears in the report as not found, or as needing a GitHub sign-in.

Your source on the other host is handled differently: validation doesn't fetch it at all. The report carries a note that this source will be checked at the time the marketplace actually synchronizes into claude.ai.